**One vague error in old support tickets**

Gwen is writing a help-desk guide from past Claude Code tickets. Several quote the same line, yet each was solved differently:

```text
MCP server "<name>" requires re-authorization (token expired)
```

Before v2.1.273, Claude Code showed that message for four different failures of a remote MCP server: an expired sign-in, a rejected credential from a `headersHelper` script, a rejected static `Authorization` header, and an HTTP 403 `insufficient_scope` refusal, in which the server asks for a permission scope. A ticket with this wording needs a look at how the server authenticates.

In v2.1.273, the first three cases got their own messages, while the `insufficient_scope` case showed the `needs you to sign in again` message. From v2.1.274, that case reads `needs additional permissions (scope: "<scope>")`. Gwen's guide should ask for the version number along with the error text.